Confirming that a newly attached file reached a Claude Managed Agents (beta) session means comparing the resource ID from the attach call with the session's current resources. The Anthropic Go SDK reports an `ID` and a `Type` for every attached resource in the `Data` field of the result. That result comes from `client.Beta.Sessions.Resources.List`, called with the session ID.

```go
listed, err := client.Beta.Sessions.Resources.List(ctx, session.ID, anthropic.BetaSessionResourceListParams{})
if err != nil {
    panic(err)
}
for _, entry := range listed.Data {
    if entry.ID == resource.ID {
        fmt.Println("attached:", entry.Type)
    }
}
```